**Set `disable_parallel_tool_use` and got a reply with no tool call. Bug?**

On the Claude API I sent `tool_choice` as `{"type": "auto", "disable_parallel_tool_use": true}`. I expected one tool call every time, yet some responses are only text, and my parser breaks.

**Answer:** That's the defined behavior. With the `auto` type, which is also the default type for `tool_choice`, the flag sets a ceiling: Claude calls at most one tool in each response. It sets no floor, so Claude remains free to answer in plain text without using any tool. Your parser should accept either a single `tool_use` block or none. A guarantee of exactly one call comes from pairing the flag with the `any` or `tool` type, which models without forced tool use reject with a 400 error.